A cloud engineer is filling in AWS sign-in details for her university department's rollout of Claude Desktop on 3P, the desktop app configured for a third-party inference provider. She sees two region fields and an account field and is unsure which values go where.

`inferenceBedrockSsoRegion` (**AWS SSO region**) takes the home region of IAM Identity Center. It is a separate setting from `inferenceBedrockRegion`, which is the region of the Bedrock runtime endpoint. `inferenceBedrockSsoAccountId` (**AWS SSO account ID**) takes the 12-digit AWS account ID that is assigned to users in IAM Identity Center. Both SSO keys are strings and have been available since version 1.6259.0.

Before typing anything, she checks the provider. Bedrock Mantle ignores both keys because it uses a bearer token only. For IAM Identity Center sign-in per user, she picks the standard Amazon Bedrock provider.